**Which children a parent-level analytics report includes**

Parent-organization reports in the beta Usage and Cost Analytics API take their membership from the moment of the request. Organizations linked under the parent at that time are included, along with the Claude usage they had before they joined. Organizations that have left are dropped entirely, so none of their usage appears. Child organizations with HIPAA readiness enabled are also left out, and the response carries nothing that signals the omission.